**How to turn on label blocking for Claude**

To stop Claude from reading Microsoft 365 files and email that carry chosen Microsoft Purview sensitivity labels, on a best-effort basis, an Owner connects a Microsoft tenant and adds the labels. Connecting requires one of the Microsoft admin roles named in the Help Center article. Anthropic's November 18, 2026 announcement of this Enterprise public beta places the steps in claude.ai, under Organization settings > Data and privacy > Blocked sensitivity labels.